Amazon Bedrock and Amazon Bedrock (bedrock-runtime) count as two separate platforms for Claude's OpenTelemetry support, yet their coverage is identical. Messages API tracing is Available on all models for both, and Managed Agents is listed for neither. OpenTelemetry is a vendor-neutral standard for capturing the full record of a request, called a trace. Choosing between the two Bedrock platforms makes no difference to which Claude APIs or models are listed as traceable.